Convinced that a refused action kills a helper agent, a developer of a marathon registration system began designing a watchdog to relaunch helpers. The worry was a helper trying to overwrite the bib-number file, being blocked, and leaving the rest of its batch undone.

A denial alone doesn't call for a relaunch. In a Claude Managed Agents multiagent session (beta), a helper is a subagent with its own thread. When the server denies one of its tool calls under the `auto` permission, where the server decides whether a call proceeds, an error tool result is recorded on that subagent's thread stream and the subagent keeps running.

Since the helper carries on, its continued activity is no evidence that the overwrite went through. The denial isn't cross-posted to the primary thread either, so the call's event and error result must be read from the subagent's own stream.